**Do I generate my own secret for verifying Anthropic's organization webhooks and send it when I register the URL?**

No, Anthropic generates it. When you create an organization webhook endpoint (beta, Claude API), Anthropic creates a signing secret with it. The value starts with `whsec_` and comes back in the `signing_secret` field.

Only two responses carry that field: the one that creates the endpoint and the one that replaces the secret. Listing or getting the endpoint later won't show it. Have the code that makes the create request write `signing_secret` to secure storage straight away, and do the same whenever you replace it.

Your handler then uses the stored secret with any Standard Webhooks library to verify each delivery's signature before trusting the event.